Rolling a live conversation back from Claude Fable 5.2 to Claude Fable 5.1 costs the conversation its reasoning, and the API gives no error when that happens. This is one example of a model switch that drops reasoning. Not every switch does, so the check has to be made for each planned move to or from Claude Fable 5.2 or Claude Mythos 5.2, ahead of the move. The topic to look up is preserved thinking across models.